**How to add a resource to an MCP server in Python**

A resource is data, such as a document, that an MCP server offers for people to attach to a message. These steps use version 2 of the MCP Python SDK and a workshop agenda stored in a company's booking system.

**1. Check who may see the data.** Unless your function checks who is asking, add the resource only if everyone who can connect to your MCP server is allowed to see what it returns.

**2. Write the function and decorate it.** The function returns the data that people will attach. On the line above it, put `@mcp.resource()` with an address for the resource.

```python
@mcp.resource("agenda://spring-workshop", mime_type="text/markdown")
async def spring_workshop_agenda() -> str:
    """Start and end time of each talk at the spring workshop."""
    response = await api.get("/events/spring-workshop/agenda")
    response.raise_for_status()  # stop if the booking system returns an error
    return response.text
```

Here `agenda://spring-workshop` is the address, and `mime_type` labels the format as Markdown. The docstring describes the data. The call to `api.get()` asks the booking system for the agenda, `response.raise_for_status()` stops the function if that system answers with an error, and `response.text` is the text that gets returned.

**3. Load the new code.** Where the server runs determines this step. Claude Code launches an MCP server that runs on your computer with each session, so start a new Claude Code session. If the server runs somewhere else, deploy the new code.

**4. Attach the resource.** Type `@` in Claude Code. The MCP server's resources are listed next to your files. Pick the agenda, and Claude Code attaches it to your message.